# How an ant CLI command ends up in a workspace

Commands from the `ant` CLI run against a workspace in a Claude Console organization, identified by a `wrkspc_...` ID. How you select that workspace depends on the kind of credential you hold.

## With an interactive sign-in

`ant auth login` issues a token that is scoped to one workspace at most. Reaching several workspaces therefore takes several sign-ins, each stored under its own named profile, and you switch between those profiles as you work. When creating a profile, you pick its workspace in the browser, or you pass `--workspace-id` and skip the picker:

```bash
ant auth login --profile other-ws --workspace-id wrkspc_01...
ant profile activate default
```

The second line matters because the sign-in makes `other-ws` the active profile, which is the profile used by any command that names none. Activating `default` returns you to your everyday workspace, and `ant auth status` confirms the active profile and workspace.

## With an organization-scoped API key

A personal or service account key scoped to the organization needs the workspace specified alongside it. The CLI reads `ANTHROPIC_WORKSPACE_ID` from the environment on its own, or the command can carry `--workspace-id`. In both places the value must be a `wrkspc_...` ID. This Messages request to `claude-opus-5-6` uses the flag:

```bash
ant messages create \
  --workspace-id wrkspc_01... \
  --model claude-opus-5-6 \
  --max-tokens 1024 \
  --message '{role: user, content: "Hello, Claude"}'
```

## One flag, two uses

On `ant auth login`, `--workspace-id` selects the workspace that the issued token is scoped to. On a command such as `ant messages create` with an organization-scoped key, it names the workspace in which that command runs.